`references/plausibility-bands/IL.md` doubles as the template for a missing plausibility band file, the table of typical deadline ranges used by the `deadlines` skill in Anthropic's legal-clinic plugin (claude-for-legal repository). A supervisor copies it and fills in one row per deadline type the clinic sees most, giving the typical range, triggering-event handling, computation-of-time rule and a short cite. The result is saved under the state's two-letter code and the skill is re-run:

```
references/plausibility-bands/{state}.md
/legal-clinic:deadlines
```